A crossword-hint app on Claude Opus 5 has a "quick hint" button whose code switches the model's reasoning off, and a "full explanation" button that leaves it on. The developer is moving to Claude Opus 5.6 and wants to keep both modes.

The off switch has no equivalent there. Thinking is always on in Claude Opus 5.6 and can't be disabled. This is a change for Messages API code coming from Claude Opus 5, 4.8, 4.7, 4.6, 4.5 or 4.1, or from Claude Sonnet 5. A request either omits `thinking` or sets its type to `"adaptive"`, and adaptive thinking is on in both cases:

```json
{"thinking": {"type": "adaptive"}}
```

Breaking that rule can return a 400 error. To keep quick hints light, the developer lowers the effort level on those requests, which is the way to get less thinking from Claude Opus 5.6.